Millions of merchants have their biggest weekend on Shopify each Black Friday, and "this year" their customers are joined by AI agents that shop alongside them. That is the setting described on the claude.com page for a webinar dated December 3, 2026, with Shopify's Farhan Thawar as speaker. The title of the event is "Engineers, agents, and Black Friday: what Shopify learned at peak."